Advice comes back encrypted from every advisor model that Claude Opus 5.6 supports. That matters to applications moving from Claude Sonnet 5 or Claude Opus 4.6, 4.7 or 4.8, where any logic that reads the advice as text has to change. The choice of advisor needs checking too: naming a Haiku model, a Sonnet model, or an Opus model released before Claude Opus 5 gets the request rejected. Both points apply to the advisor tool (beta) in the Messages API.